A back-pay figure that looks clean but is wrong is the specific failure Anthropic's employment-legal plugin tries to prevent during dismissal reviews. So when severance modeling, settlement posture or an exposure estimate calls for such a number, Claude is told to leave the computation to the regular-rate scaffold in `wage-hour-qa` Step 2a rather than do it in the review itself. Any resulting amount is labeled `[verify — consult wage-and-hour counsel before asserting or paying]`. The instruction comes from the plugin's termination-review skill.